Two omissions behave very differently when a platform, a company serving Claude to its own end customers through Amazon Bedrock, sends traffic meant for Enterprise Frontier Safeguards (EFS). Dropping the user profile, or supplying one that isn't linked to the project, is loud: the call ends in a 400 error. Dropping the end customer's project is quiet: Claude can still answer, outside EFS, with nothing in the way of an error. Since errors can't be relied on to catch the second mistake, each EFS call has to carry the project ID along with its linked `user_profile_id`.